An A/B test is running on a museum's visitor guide. Two prompts are being compared, and the developer wants to know which one leads to more pages being opened from the museum's site. So far, she has been counting by reading transcripts.

The Messages API already reports the number. When a request includes the web fetch tool, which retrieves webpages and PDFs for Claude, the response's `usage` object holds a `server_tool_use` object, and its `web_fetch_requests` field gives the count of fetches for that request:

```json
{
  "usage": {
    "input_tokens": 25039,
    "output_tokens": 931,
    "cache_read_input_tokens": 0,
    "cache_creation_input_tokens": 0,
    "server_tool_use": {
      "web_fetch_requests": 1
    }
  }
}
```

This response involved one fetch. Recording that field for every request, tagged by prompt variant, replaces the manual tally. The count is not a charge, because web fetch on the Claude API costs only standard tokens.